An internal desktop utility at a translation agency lists past Claude batches. Its developer wants control over when each additional chunk of results is requested, for example to update a progress label between chunks.

Manual pagination in the Anthropic C# SDK gives that control. A page object offers three members: the `Items` property holds the current page's entries, the `HasNext()` method reports whether another page exists, and `Next()` requests it from the Claude API.

```csharp
var page = await client.Messages.Batches.List();
while (true)
{
    foreach (var item in page.Items)
    {
        Console.WriteLine(item);
    }
    if (!page.HasNext())
    {
        break;
    }
    page = await page.Next();
}
```

The loop ends once `HasNext()` returns false. With `client` as an `AnthropicClient`, the developer can place the label update just before `await page.Next()`, since nothing more is fetched until that line runs.